A biotech lab's setup script reapplies the same settings for its agents' environments on every release and retires old ones again to be safe. The developer expects a notification per call and counts far fewer.

Claude Managed Agents webhooks (beta, on the Claude API and Claude Platform on AWS) stay quiet when nothing changed. `environment.updated` fires only if at least one field changed, so a no-op update emits nothing. `environment.archived` fires on archiving, but re-archiving an already-archived environment emits nothing. `environment.created` marks a new environment, and `environment.deleted` fires even when the deleted environment was already archived; that event is final, with no object left to fetch.

The script should not wait for an event after a repeated call. It also cannot track an environment's work items this way, because they emit no webhook events.